Lucía's data pipeline needs two configuration values and an install step before its tests run. She keeps these in a note and expects to paste them in whenever Claude works on the code remotely.

Claude Code has a place for them: the cloud environment. Every Claude Code cloud session, meaning a session that runs on cloud infrastructure, runs in one. A cloud environment is a saved configuration that controls three things: network access, environment variables, and setup scripts. Her two values belong in environment variables, and her install step belongs in a setup script.

Lucía has no environment yet. In that case, onboarding can set up one named **Default**, which has **Limited** network access. If her pipeline must reach something that this level doesn't allow, the environment's configuration is where she changes what sessions can reach.